Vault references for a session in Claude Managed Agents (beta) go in the `vault_ids` field of the create request. A vault is a store of OAuth credentials, and the session uses those credentials when the agent calls MCP tools that require authentication. Anthropic manages token refresh on the developer's behalf. The field is named `vaultIds` in the Java SDK, `vaultIDs` in PHP, `VaultIds` in C#, and `VaultIDs` in Go.